**Why Anthropic piloted Claude in Chrome with outside users**

Claude in Chrome is a Claude extension for the Chrome browser that lets users instruct Claude to take actions on their behalf. Anthropic announced a research preview of it on August 25, 2025, in a post titled "Piloting Claude in Chrome," and explained there why it wanted to observe the extension in real use before a wider release.

The central threat was prompt injection, an attack in which malicious actors hide instructions in websites, emails, or documents to trick an AI into harmful actions without the user's knowledge. Anthropic had already tested the extension adversarially, but it said internal testing can't replicate the full complexity of how people browse in the real world. It named three things that such testing fails to capture in full: the specific requests people make, the websites they visit, and how malicious content appears in practice. The threat was also moving, since, according to Anthropic, malicious actors are constantly developing new forms of prompt injection attacks.

The research preview was Anthropic's answer to that gap. The company said the preview would let it partner with trusted users in authentic conditions, "revealing which of our current protections work, and which need work."

Anthropic planned to feed the findings into two layers of defense: its underlying models and its prompt injection classifiers, which are detectors for suspicious instruction patterns and unusual data access requests. By uncovering real-world examples of unsafe behavior and new attack patterns that controlled tests do not contain, it intended to teach its models to recognize the attacks and account for the related behaviors. The safety classifiers were to act as the backstop, picking up anything the model itself misses.